**Q: I'm building on the Claude Code SDK and want to show users how close they are to their rate limit. Does the SDK surface that?**

It has since Claude Code 2.1.45, which added two types to the SDK: `SDKRateLimitInfo` and `SDKRateLimitEvent`. With them, SDK consumers can receive rate limit status updates that include utilization, reset times and overage information. The same release made an unrelated configuration change as well: Claude Code gained support for reading the `enabledPlugins` and `extraKnownMarketplaces` settings from directories passed with `--add-dir`.